**Q: Two leads, same score. I'm guessing the one with fresher news goes first in the lead-finder skill?**

Correct. The lead-finder skill in Anthropic's Small Business plugin breaks scoring ties toward signal recency. A signal, or trigger, is evidence that something is happening at a company right now, such as a permit filing or a leadership change. The skill's scoring guide puts the rule this way: "A trigger from last week beats one from last quarter." When two companies finish level on the weighted score of fit, signal and reachability, the one whose trigger is more recent takes the higher rank.